Kenji manages releases for a consultancy that is about to put its Zoom App in front of real customers. His developers have used one client ID and one secret throughout testing, and he asks whether the live version can reuse them. The partner-built Zoom plugin in Anthropic's knowledge-work-plugins repository advises otherwise. A note in its Zoom Apps SDK environment variables reference says: "Use separate development and production app credentials." The reference places the values for `ZOOM_APP_CLIENT_ID` and `ZOOM_APP_CLIENT_SECRET` at Zoom Marketplace -> your Zoom App -> App Credentials. Kenji has the team keep the same variable names in both environments and fill them with different values, development credentials for testing and production credentials for the live app. The reference's other note still applies in each environment: `ZOOM_APP_CLIENT_SECRET` is kept server-side only.